**Q: What access do I need before I start connecting Claude to Okta?**

Three things have to be in place for Okta single sign-on (SSO). The first is the right role in Claude: Owner or Primary Owner on a Team or Enterprise plan, or Admin in a Console organization (which also needs a parent organization). The second is administrator access in Okta, since you'll create and configure an application there. The third is your domain, which must already be verified in Claude's Identity and access settings. If domain verification isn't done yet, the Help Center article "Set up single sign-on" walks through the full setup path, including that step.